**Q: Inputs for the 00b judge-setup prompt in the Claude Code Migration Kit?**

Two prerequisites and two placeholders. Before running `prompts/00b-judge-setup.md`, you need a signed-off feasibility verdict and the call #3 test census from the feasibility report. The census records which tests hit the public surface and which import internals.

The placeholders to fill in are `[target language]`, the language you are migrating to, and `[reviewer model]`, the model that runs the adversarial reviewers of the rewritten tests. The reviewer model comes from the Model plan that was signed off at the feasibility gate.